**Q: My habit with any infrastructure upgrade is to refresh every credential at the same time. Our Claude Enterprise MCP tunnel came up from an alpha chart, is past 3.0.0 now, and still lists a Beta token. Same treatment?**

Make an exception here. On release 3.0.0 or later, the Beta token shouldn't be rotated for an upgrade, because rotation disconnects the tunnel clients that use that token.

You can see whether the tunnel has one on its page in claude.ai, under **Organization settings > Tunnels**, where it's labeled **Beta token**. Checking for it is one of the steps to take before migrating a tunnel that dates from the research preview. If it's there, keep it as it is and carry out the upgrade to the new release without touching it.